**Q: I'm building a Zoom S2S OAuth app. I pass my scopes in the authorization URL like any other flow, don't I?**

No. For S2S (server-to-server) OAuth apps and Chatbot apps, scopes are configured during app creation in Zoom Marketplace. The OAuth skill of the partner-built Zoom plugin in Anthropic's knowledge-work-plugins repository lists the steps:

1. Go to your app at https://marketplace.zoom.us.
2. Click the "Scopes" tab.
3. Select the required scopes, Classic or Granular.
4. Click "Continue".

The token then includes all the configured scopes. Requesting scopes in the authorization URL is the method the skill describes for User OAuth and Device Flow.